Halfway through swapping encryption keys for a hotel concierge agent, a developer pauses. If the servers hold only the new key, what reads the credentials that the old key encrypted?

A self-hosted Claude Managed Agents server with `store.backend: postgres` has a setting for this stage. `store.credentials_encryption_keys_retiring` holds earlier encryption keys that the server can still decrypt with during a key rotation. It has no default, and it needs `store.credentials_encryption_key`, the key that encrypts stored credentials, to be set as well.

The setting is environment only, so the old key goes in `CMA_STORE__CREDENTIALS_ENCRYPTION_KEYS_RETIRING`; placing it in the settings file stops the server from starting. With Docker Compose, the container receives only variables in the `cma-server` service's `environment:` list. A missing name is added there, the value goes in `.env`, and `docker compose up -d` applies it.